**Where else can I see a user-profile message?**

*The API won't return one of our Safety Case's flagged messages because it was sent with a user profile. How do we investigate it?*

Look for the message's Transcript file in the Case bucket of the workspace that it belongs to. The Safety Cases API (beta) can't return a message sent with a user profile when you use an access token on Claude Platform, where the read gives a 404 error. On Claude Platform on AWS and Claude Models on Google Cloud (Anthropic managed), you can't read such a message through the API at all. In each case, the Transcript file is the fallback. It depends on the workspace having a Case bucket, so check that first.